**A single text block makes one citable chunk**

A custom content document in the Claude API citations feature treats an article as one chunk when the entire article body is passed as a single text block in its `content` list:

```python
document = {
    "type": "document",
    "source": {"type": "content", "content": [{"type": "text", "text": body}]},
    "title": title,
    "citations": {"enabled": True},
}
```

Here `body` is the full article text. A citation to this document has the whole article in `cited_text`, the field that holds the quoted source text, not one sentence from it. The Claude Cookbook's Python example, which uses `claude-sonnet-5-5`, shows the full "Order Tracking Information" article returned this way.